**What `oversized_image` leaves unchanged**

The `oversized_image` setting in an image block's `transformations` field decides whether the Claude Messages API downsizes an oversized image or rejects it. Padding (which never discards content), format conversion and orientation correction proceed as usual under either value. The hard limits are separate rejections: 8,000 px on the longest side, plus a stricter per-image limit on many-image requests. Neither `"downsize"` nor `"error"` gets an image past them.